A property-management assistant relies entirely on webhooks to keep customer approval records current. After its endpoint was disabled for a weekend migration, several records were wrong, and a declined applicant still showed as waiting.

Webhooks alone can't track Enterprise Frontier Safeguards (EFS) status on Claude Platform. These changes send no `user_profile.program_status_updated` event:

* A change to `pending` because the platform marked a customer.
* A decline of a user profile without EFS approval.
* A change before the webhook endpoint is registered or while it's disabled.
* A change whose last delivery retry fails.
* A user profile's deletion.

The team needs a scheduled check alongside the webhook. The job retrieves each customer's user profile with `GET /v1/user_profiles/{id}` and reads `programs.efs`. Listing profiles won't serve, because the list returns that field as `null`.